**Q: I'm a regular employee, not on the HR team. I figured the payslip part of the Remote.com plugin for Claude was only for employers. True?**

That belief is mistaken. The remote-payroll-and-payslips skill in the Remote.com plugin is described as serving employees and employers alike. With it, either can view payslips, salary history and payroll breakdowns in Remote. The skill is intended for moments when a user brings up topics such as payslips, pay stubs, paychecks, salary, net pay, deductions or a payroll period, so a question about the deductions on your paycheck is within its range. A different skill in the plugin, remote-reporting, is the one described as being for employers.